`undefined` keeps appearing at the end of hive reports in a beekeeping log app. Its TypeScript handler accepts any Claude stream event whose name ends in "delta" and appends `event.delta.text` to the report.

Two events have such a name, and they hold different things. `content_block_delta` is an incremental content update, sent for each token or chunk. `message_delta` is a message-level update containing `stop_reason` (why the reply ended) and usage. On the wire they look like this:

```
event: content_block_delta
data: {"type":"content_block_delta","index":0,"delta":{"type":"text_delta","text":"Hello"}}

event: message_delta
data: {"type":"message_delta","delta":{"stop_reason":"end_turn"},"usage":{"output_tokens":12}}
```

The fix is an exact match. The app appends text only when `event.type === "content_block_delta"` and `event.delta.type === "text_delta"`, and it looks to `message_delta` for the stop reason and the token count.